ThoughtSpot's agentic analytics platform delivers decision-ready insights to business users, as Anthropic described it on September 23, 2026. Those insights are grounded in the semantic and context layer of the user's own company, so that trusted answers come through deterministic and verifiable queries. Francois Lopitaux, SVP Product Management at ThoughtSpot, said: "Our Agentic Analytics platform runs on Claude."